Text extracted from a webpage can pass through a filter of your own on its way to Claude. In Anthropic's TypeScript SDK, a driver for the beta browser toolset does this with two statements, where `redact` is the developer's function:

```typescript
const result = await super.execute(ctx, name, input);
return name === "get_page_text" ? redact(result as string) : result;
```

Results from other members (browser operations) are returned untouched. Plan for one consequence: the SDK will count every member as implemented, so members that the driver can't serve need disabling in `configs`. The two statements form the body of the driver's overridden `execute` method.